**Q: Starting a project on Claude Opus 5.6. What effort level would you begin with?**

Go with `medium`. It is the default for Claude Opus 5.6, a model aimed at long-running agentic coding and knowledge work, and the recommendation is to set it explicitly anyway. In the Python SDK's Messages API call, that argument is:

```python
output_config={"effort": "medium"}
```

From there, try the other levels on your own tasks; the model supports all five (`low`, `medium`, `high`, `xhigh`, `max`). Choose `low` wherever quality holds up, and go higher where the improvement justifies the cost. Adaptive thinking is always on for Claude Opus 5.6, which makes effort your main control over how much it thinks and what each request costs.